Which Fable model is still served by Anthropic even though a newer one has become current? The answer is Claude Fable 5, whose release date was June 9, 2026. Someone choosing a Fable model for a new project on the Claude API should know that Claude Fable 5.2 is the current one. A team with an existing integration can keep calling the older model, since its status reads "Active (legacy)", but that team should consider a migration to Claude Fable 5.2.